**Which terms apply when you ship an agent to customers**

A company offering its customers and end users a product or service powered by the Claude Agent SDK will want to know what governs that use. A particular component or dependency may be under a different license, which its own LICENSE file indicates. Apart from such cases, the governing agreement is Anthropic's Commercial Terms of Service, published at https://www.anthropic.com/legal/commercial-terms.